Priya builds a release-notes plugin for Claude Code. She created an empty folder for its slash commands, pointed the manifest's `commands` path at it, and planned to fill it later. Her debug log now shows this line each time the plugin loads:

```text
Warning: No commands found in plugin <name> custom directory: <path>. Expected .md files or SKILL.md in subdirectories.
```

Claude Code writes this warning when the `commands` path in a plugin's manifest (`plugin.json`) does exist, but contains neither `.md` files nor a subdirectory holding a `SKILL.md`. The folder is real, and it simply offers nothing to load. Priya has two ways to clear the warning. She can put the command files into that directory, or she can delete the path from the manifest if the plugin doesn't need it.